# Design Note: `SummaryIndexedVectorDB`

**Purpose.** This Python class implements Level 2 of the Claude Cookbook guide to Retrieval Augmented Generation (RAG), published July 2, 2024. Level 2 is summary indexing: document chunks are not embedded on their own, but together with a concise summary that Claude has written for each one.

**Input.** The class reads a JSON list produced earlier with `json.dump(summarized_docs, f, indent=2)`. Each record carries `chunk_link`, `chunk_heading`, `text` and `summary`.

**State.**

```python
class SummaryIndexedVectorDB:
    def __init__(self, name, api_key=None):
        if api_key is None:
            api_key = os.getenv("VOYAGE_API_KEY")
        self.client = voyageai.Client(api_key=api_key)
        self.name = name
        self.embeddings = []
        self.metadata = []
        self.query_cache = {}
        self.db_path = f"./data/{name}/summary_indexed_vector_db.pkl"
```

**Decision 1: one embedded text per chunk.** Heading, original text and summary are merged into a single string, which the Voyage AI API embeds:

```python
texts = [
    f"{item['chunk_heading']}\n\n{item['text']}\n\n{item['summary']}" for item in data
]
```

**Decision 2: keep whole records as metadata.** The full item is stored beside its embedding, so a search result gives access to the link, heading, text and summary.

**Decision 3: an optional key argument.** The client here is a `voyageai.Client`, not an Anthropic client. A caller may pass `api_key`, and otherwise the value comes from the `VOYAGE_API_KEY` environment variable.

**Decision 4: cache queries.** The `query_cache` dictionary maps a query to its embedding, which makes repeated queries more efficient.

**Decision 5: persist to disk.** Embeddings, metadata and the query cache are written to a pickle file whose path is built from `name`. A later session loads that file quickly instead of embedding the chunks again.